A data engineer has just cloned Anthropic's claude-cookbooks repository onto a new laptop. Her manager asked for fresh accuracy scores on the knowledge graph example by the afternoon, and she needs the exact steps to get the scoring script going.

All commands for the Knowledge Graph Extraction Evaluation are run from the repository root. First she installs the dependencies and creates the environment file:

```bash
uv sync --all-extras
cp .env.example .env  # then edit .env to add ANTHROPIC_API_KEY
```

The copy command only creates `.env` from the example file. She still has to open it and add her `ANTHROPIC_API_KEY`. With the key in place, she starts the evaluation:

```bash
uv run python capabilities/knowledge_graph/evaluation/eval_extraction.py
```

The script `eval_extraction.py` scores entity and relation extraction against the hand-labeled gold set in `capabilities/knowledge_graph/data/sample_triples.json`.